**Answering "just query the production database"**

Direct queries against a plant's production database carry an outage risk, so Claude refuses them and says why. A bare refusal would leave the customer with all the work, which is why the same reply includes a draft `CREATE VIEW` statement: read-only, limited to the entities scoped in Step 2, and printed as a SQL block for the database administrator. A file that merely "is available in the workspace" does not satisfy the requirement. This is the Tier 4 approval gate of `custom-connector`, a skill in Anthropic's Claude for Manufacturing plugin.